Cotality's MCP server appears in the Claude marketplace under the name Cotality, with the one-line description "Access Cotality’s property and location intelligence". The listing carries an "Add to Claude" button and presents the server as a way to work with Cotality's property data and analytics from inside Claude. Its address is https://claude.com/marketplace/plugins/cotality-mcp-server.